**When the Ruby SDK picked up newer Claude models**

Typed computer and browser toolset tool calls reached the Anthropic Ruby SDK on 2026-10-07, and they shipped in version 1.77.0 together with the model `claude-haiku-5-5`. The release of 2026-11-09, version 2.7.0, brought a pair of models at once: the Fable model `claude-fable-5-2` and the Mythos model `claude-mythos-5-2`. Of these three identifiers, the Haiku one entered the SDK first, during the 1.x series.